Four different times appear in the export a lab informatics specialist is converting: when a sample was read, when the run began, when it finished, and when the file was exported. Her first draft puts them all in one place.

The field classification guide of the instrument-data-to-allotrope skill, in the Bio-Research plugin of anthropics/knowledge-work-plugins, spreads timestamps across several Allotrope Simple Model (ASM) locations according to what they describe. The measurement time goes in `measurement-document` as `measurement-time`. The run start and run end both go in `analysis-sequence-document`, as `analysis-sequence-start-time` and `analysis-sequence-end-time`. The data export time goes in `data-system-document`, the document for software and file information, and the guide marks it as a custom field rather than naming one. The guide asks for ISO 8601 format for these timestamps.